**Lab exercise: does a stronger system prompt change Claude's batching?**

Goal: using the Python SDK and the Claude Messages API, compare two runs of one agent on `claude-opus-5-6` and see whether it makes parallel tool calls, meaning several `tool_use` blocks in one response.

**Step 1.** Run a task with independent lookups under your current system prompt. Save every Message object that `client.messages.create` returns in a list.

**Step 2.** Score the list with this function:

```python
def avg_tools_per_message(messages):
    tool_call_messages = [
        msg for msg in messages
        if any(block.type == "tool_use" for block in msg.content)
    ]
    total_tool_calls = sum(
        len([block for block in msg.content if block.type == "tool_use"])
        for msg in tool_call_messages
    )
    return (
        total_tool_calls / len(tool_call_messages) if tool_call_messages else 0.0
    )
```

Responses without a tool call are filtered out, and a run with no tool calls scores 0.0. A score greater than 1.0 signals that parallel calls are working.

**Step 3.** Weak prompting is a common reason for missing parallel calls, since default prompting might not be sufficient. Add the stronger block, recommended for that case, to the system prompt:

```text
<use_parallel_tool_calls>
For maximum efficiency, whenever you perform multiple independent operations, invoke all relevant tools simultaneously rather than sequentially. Prioritize calling tools in parallel whenever possible. For example, when reading 3 files, run 3 tool calls in parallel to read all 3 files into context at the same time. When running multiple read-only commands like `ls` or `list_dir`, always run all of the commands in parallel. Err on the side of maximizing parallel tool calls rather than running too many tools sequentially.
</use_parallel_tool_calls>
```

**Step 4.** Repeat the task and score it again. As an arithmetic check, six calls across six tool-calling responses give 1.0, and six calls across three give 2.0.